**An `implicit: true` entry I never created**

*Q: Hi all, slightly puzzled. I listed the workspaces for one of our service accounts, and the very first item is a membership nobody on my team added. It has `"implicit": true` on it. Did something go wrong?*

Nothing went wrong. That entry is the implicit membership in the default workspace. In the Claude API, List Workspaces For Service Account (`GET /v1/organizations/service_accounts/{service_account_id}/workspaces`) includes it when the service account has no explicit default-workspace membership. In that case the implicit membership is marked `implicit: true` and returned as the first entry on the first page of results. If your code needs to tell it apart from the explicit memberships, check the `implicit` field on each entry.